**SpotDraft Plugin for Claude: Described Abilities Compared with Tool Names**

The Claude marketplace listing for SpotDraft, a plugin that connects Claude to a SpotDraft contract workspace, presents the plugin in two ways. It describes in prose what Claude can do, and it gives a list of tool names. The table pairs several described abilities with the tools whose names share their subject.

| Ability stated in the listing | Tools with a related name |
|---|---|
| Pull up contract details and metadata | `get_contract_details` |
| Pull up version history | `get_contract_versions` |
| Search and filter across the entire contract repository | `get_contract_list` |
| Look up counterparties | `get_counter_parties`, `get_counter_party_details` |
| Look up templates | `get_templates`, `get_template_details`, `get_template_metadata` |
| Query legal intake requests and tasks | `get_legal_intakes`, `get_legal_intake_by_id` |
| Run analytics queries against contract data for reporting | `get_analytics_catalog` |

The tool list is more granular than the prose. Several tools for retrieving contract information name subjects that the description does not spell out: `get_contract_content`, `get_contract_status`, `get_contract_types`, `get_contract_activity_log`, `get_contract_approvals`, `get_contract_download_link`, `get_contract_key_pointers` and `get_related_contracts`. Together with `get_contract_list`, `get_contract_details` and `get_contract_versions`, these make eleven contract retrieval tools. The plugin also includes `get_key_pointers`, a separate tool from `get_contract_key_pointers`.

The pairings in the table rest on the names alone, since the listing gives each tool's name without a description or parameters.